Code that has to see every entry of a Claude API listing cannot rely on a plain `.await` in Rust, since that yields only one page. Anthropic's Rust SDK, in beta, will fetch all the pages on request, and you consume them by looping on `try_next().await?`. To switch this on, end the `list()` call with `.auto_pager()` where the `.await` would have been.